Adding a trait that the best and worst customers share makes a customer profile look thorough while worsening the search for look-alikes. Suppose the top 25% and bottom 25% of customers by value are both evenly spread across industries: industry then does not belong, and Claude is instructed to say so rather than include it for completeness. This rule comes from the Ideal Customer Profile method in the lead-finder skill of Anthropic's Small Business plugin.